`ant auth login --no-browser` is the variant of the Anthropic CLI's OAuth sign-in for a remote host where no browser is available. A plain `ant auth login` opens a browser for you. With the flag, `ant` prints the authorize URL in the terminal and then accepts the resulting code back in that same terminal.

```sh
ant auth login --no-browser
```

It is still an interactive login for development. Unattended workloads such as CI, servers and containers should authenticate to the Claude API with Workload Identity Federation.